An organization that manages Claude Desktop on third-party (3P) deployments from the Enterprise Admin Console sets a supported key on the console's pages. When no page offers a field for that key, a configuration file import or the Admin API does the job. Keys that can be stored this way in the hosted configuration show an "Admin Console" badge without hover text. Other keys, `bootstrapUrl` among them, cannot be stored there or set from the console at all; they have no badge and are marked "Not available".